A podcast studio's script generator saves whatever text the Claude API returns as a draft. An editor finds one draft with nothing in it and another that stops in the middle of a sentence. The developer also wonders why the rate limit was reached on a day with so few usable scripts.

Both drafts came from refusals: 200 responses with `stop_reason: "refusal"`. What `content` holds depends on when the refusal arrived. Before any output, `content` is empty and there is nothing to keep. Partway through, `content` holds the blocks produced before the refusal. Those blocks are incomplete, and the generator should discard them instead of filing them as a draft.

Timing makes no difference to rate limits. A refused request counts against them whether the refusal came early or late.